**`events/stream` and the lifetime of push state**

`events/stream` is the long-lived request that delivers events as notifications in the push mode of the Model Context Protocol (MCP) Events Extension. According to the non-normative SDK guidance in SEP-3415 (2026-10-05), the server's push state is scoped to the lifetime of this request. Once it closes, every polling loop and listener tied to it stops.